# Worked example: browser sign-in to Microsoft Foundry on a macOS and Windows fleet

An IT team wants per-user identity for Claude Desktop on 3P with Microsoft Foundry and prefers that staff not type verification codes. It chooses in-app Entra ID sign-in with the browser flow. The Foundry resource, the model deployment and the Entra ID app registration already exist.

On an evaluation device, the administrator opens **Developer > Configure Third-Party Inference…** and, in **Connection**, switches **Inference provider** to **Foundry**. The **Foundry credentials** card is completed like this:

| Field | Value |
| - | - |
| Credential kind | **Interactive sign-in** |
| Azure AI Foundry resource name | `your-foundry-resource` |
| Entra ID tenant ID | `00000000-0000-0000-0000-000000000000` |
| Entra ID client ID | `11111111-1111-1111-1111-111111111111` |
| Entra ID sign-in flow | `browser` |
| Azure AI Foundry base URL | empty, since no gateway is used |

The API key field is hidden with this credential kind. Leaving the flow empty would have selected the default device-code flow.

Next, under **Models**, the administrator adds a **Model list** entry holding the Microsoft Foundry deployment name. At least one entry is needed.

With the resource name and tenant ID in place, the **Egress** section lists the Foundry endpoint and `login.microsoftonline.com`, and the network team allows both.

**Export** yields a `.mobileconfig` file for macOS or a `.reg` file for Windows, and the team deploys the matching file through MDM. The browser flow needs no per-device preparation.

At first launch a user clicks **Sign in with Microsoft**, signs in and approves access in the default browser, sees a confirmation page, and switches back to Claude Desktop without entering any code.